At an auction house, a developer has written the Docker Compose files that will let Claude Enterprise reach a private lot-catalog MCP server, and must now decide who makes the TLS files. An MCP tunnel's proxy needs a server certificate from a certificate authority (CA) that the tunnel trusts. Choose the first option that fits:

- **Your own server certificate:** when the CA key must stay out of the deployment. You issue the certificate, and no setup component runs.
- **Your own CA:** when the deployment can't have a setup token or access to `api.anthropic.com`. You create the CA, and setup reads it from `data/own-ca`.
- **Setup token:** otherwise. The setup component creates the CA and server certificate, using the tunnel certificate API (beta).

On either own-certificate path, if the tunnel already has a setup token, revoke it and check the tunnel's CAs first.